**If a Claude stream sends more than one `message_delta` event, which `usage` number is the real token count?**

The most recent one. In a streamed Claude Messages API response, the token counts in the `usage` field of `message_delta` are cumulative: each value is a running total, not the amount added since the previous event. A stream can include one or more of these events, so overwrite your stored count each time rather than adding to it. Given this event as the last `message_delta`:

```sse
event: message_delta
data: {"type": "message_delta", "delta": {"stop_reason": "end_turn", "stop_sequence":null}, "usage": {"output_tokens": 15}}
```

the output total is 15 tokens. Summing cumulative values across several events would count the same tokens repeatedly.